A small-business owner with no HR department is the person most exposed when a screening decision rests on a protected characteristic, and also the least equipped to defend that decision. Such characteristics include age, sex, race, national origin, disability, religion and several protected by state law, and decisions that turn on them are unlawful. This is the argument made by Anthropic's hiring-screener skill, in the small-business plugin, as one of two reasons for telling Claude to score applicants on the job post's requirements alone.